**Q: I normally run `ant auth login --profile admin --admin` for Claude Console admin work. Same command for organization webhooks?**

Change two things. The organization webhooks endpoints need an `org:admin` token scoped to the default workspace or to none, and the way to get an unscoped one from the `ant` CLI is to pass `--scope "org:admin"` where you had `--admin`. Also pick a different profile name, for example `webhooks`, and use it in the login command and again in the command that prints the token:

```bash
unset ANTHROPIC_API_KEY
ant auth login --profile webhooks --scope "org:admin"
export ANTHROPIC_AUTH_TOKEN=$(ant auth print-credentials \
  --profile webhooks --access-token)
```

The `unset` line matters because the SDK and CLI use the key and ignore the token while `ANTHROPIC_API_KEY` is set. Signing in with `org:admin` requires the admin role.